A build engineer browsing the anthropics/oncall-kit GitHub repository, Anthropic's unmaintained reference kit for putting Claude in an incident channel, opened a file describing a 2026-06-09 incident and wondered whether it recorded a real outage. It did not. The repository keeps fictional incident threads as test fixtures under `test-fixtures/corpus/threads/`, and this one, `INC-2018.md`, says so in its heading: "FICTIONAL — test fixture".

The file imitates an incident channel thread from start to finish. At 08:38, alerts-bot reports `mq-depth` firing. Priya Shah picks it up, turns to the `mq.depth` panel and the coordinator logs, and gives the search:

```
grep 'lease\|lock' coordinator.log
```

She checks the releases feed for a deploy that touched the coordinator, names the root cause as "slow drain overnight; capacity dip", and records the fix as "noted; auto-recovered". At +12m she reports metrics back to baseline and resolves the incident.